**When an Artifact version will not fit in one file**

Some Artifact versions, such as those with more than one file, cannot be delivered as a single file by the Claude Compliance API's version download, `GET /v1/compliance/apps/code/artifacts/{artifact_id}/versions/{version_id}`. The error's message indicates whether repeating the request with `multi_file_format=zip` for a ZIP archive is the next step; it does not help for a Claude Doc or a Claude Sheet. A client recognizes the case by HTTP status `422` with `error.details.error_code` set to `multi_file_unavailable`.